Setting up an intercepting proxy seems like a lot of effort just to see why the Claude API rejects a request from a craft brewery's label-copy tool. The Go developer only wants to read what was sent and what came back.

Both are available from the error itself. In the Anthropic Go SDK, a non-success status produces an `*anthropic.Error`, which has two methods for this job: `DumpRequest` serializes the HTTP request and `DumpResponse` serializes the HTTP response. Match the type with `errors.As`, then convert each result to a string and print it:

```go
var apierr *anthropic.Error
if errors.As(err, &apierr) {
	println(string(apierr.DumpRequest(true)))
	println(string(apierr.DumpResponse(true)))
}
```

The block prints nothing for errors that did not come from the API. A failed connection, for example, appears as a `*url.Error` instead.